**How are the helper headers named in the Zoom Video SDK for Windows? I'd rather learn the pattern than look up each one.**

They sit in a `helpers/` folder, and ten of the twelve listed in the partner-built Zoom plugin's Windows reference (anthropics/knowledge-work-plugins) follow the pattern `helpers/zoom_video_sdk_<name>_helper_interface.h`. The names are `user`, `audio`, `video`, `share`, `chat`, `recording`, `livestream`, `livetranscription`, `phone` and `video_source`. For example:

```cpp
#include "helpers/zoom_video_sdk_chat_helper_interface.h"
#include "helpers/zoom_video_sdk_video_source_helper_interface.h"
```

Two files break the pattern by dropping `_helper` from the filename, though they stay in the same folder. They cover the command channel, which is used for custom signaling, and raw audio sending:

```cpp
#include "helpers/zoom_video_sdk_cmd_channel_interface.h"
#include "helpers/zoom_video_sdk_audio_send_rawdata_interface.h"
```